**Do I need a `done` boolean to escape a switch nested in a loop?** My Claude Managed Agents stream reader in Go sets a flag in one case and tests it after the switch. It feels clumsy.

A loop label replaces the flag. In Go, a bare `break` inside a `switch` leaves only the switch. Write `events:` directly above `for stream.Next()`, and any case in the `AsAny()` type switch can leave the entire loop with `break events`:

```go
events:
for stream.Next() {
    switch stream.Current().AsAny().(type) {
    case anthropic.BetaManagedAgentsSessionStatusTerminatedEvent:
        break events
    }
}
if err := stream.Err(); err != nil {
    panic(err)
}
```

Execution resumes at the `stream.Err()` check. Use `break events` as well for `BetaManagedAgentsSessionStatusIdleEvent` when its `StopReason.Type` isn't `"requires_action"`.